**Spotting an MCP server that connected with no tools**

An MCP server can connect to Claude Code and still supply 0 tools. Version 2.1.128 (May 4, 2026) made that case visible by flagging such servers, and it also started showing how many tools connected servers have. Both pieces of information appear after running the `/mcp` slash command in a session:

```
/mcp
```